**What is GitLab doing on the Claude Marketplace? I thought it was just a place to host repos.**

GitLab appears on the Claude Marketplace as a "Powered by Claude" product, and its listing presents it as more than repository hosting. The listing calls GitLab "a unified DevSecOps platform," meaning one platform that covers development, security and operations work together. It names three groups of users: developers, security teams, and platform teams. Those teams use GitLab, in the listing's words, "to plan, build, secure, and ship software." The tagline on the listing reads "The DevSecOps platform that delivers speed and control." These descriptions are the listing's own account of the product.